`delete:compliance_user_data` is a scope that lengthens the creation of an Enterprise Admin API key by one click. An Enterprise Admin API key is the admin credential of a Claude Enterprise organization, created on the API settings page in claude.ai. You normally name the key, select its scopes, and click **Create**. With `delete:compliance_user_data` among the selected scopes, you follow **Create** by clicking **Confirm and create key**.